# What `forkSession()` returns

`forkSession()` in the TypeScript Agent SDK resolves to `{ sessionId }`, where `sessionId` is the UUID of the newly created session. Passing that value as the `resume` option continues the conversation in the fork. One limit applies: the original session's file checkpoints are not included in the fork, so the fork cannot be rewound to a checkpoint that was captured before it was made.

```typescript
import { forkSession, query } from "@anthropic-ai/claude-agent-sdk";

// originalId is the UUID of the session being forked
const { sessionId } = await forkSession(originalId);

for await (const message of query({
  prompt: "Try the other approach",
  options: { resume: sessionId },
})) {
  console.log(message);
}
```